The developer of a math tutoring app on Claude Sonnet 5.5 is budgeting test runs. She is about to fix code that re-renders the system prompt each turn, and she assumes she must rerun her whole eval just to get a "before" number.

She can skip that run. Her work is a preserved-thinking migration on the Claude API: changing a request-building harness so that it stops editing earlier content, which invalidates the `thinking` blocks that follow the edit. Its three-arm validation protocol defines Arm 1 as the harness as it is today, represented by the eval's existing score with no new run. She records that score as the baseline, provided those runs got no 400 errors from the preserved-thinking check. Her new runs go to Arm 2 (unchanged harness with `drop_block`) and Arm 3 (fixed harness with `drop_block`), on the same frozen inputs.